Migrating from Claude Fable 5 to Claude Fable 5.1 breaks Claude API code that required a tool call, since the newer model returns a 400 for `tool_choice` types `any` and `tool`. The fix, which holds for every model with this restriction, has three parts. Write the expectation into the prompt, for instance "Use the search_database tool to answer". Inspect each response for a tool call and retry when none came, because Claude may answer without one. Finally, replace the forced value with `auto`:

```json
"tool_choice": {"type": "auto"}
```